The report-only-systems rules in Anthropic's Claude for Financial Advisors plugin specify where holdings come from when the portfolio system can identify accounts, look up a current value and run reports but returns no structured holdings. Since such a system supplies no holdings, the advisor provides them. Holdings, with their quantity, market value and cost basis, reach Claude as an upload, an export or a paste from the advisor.